**My understanding is that `/comps` hands back a written summary along with the workbook. Correct?**

Correct. The final step of the `/comps` command in anthropics/financial-services has Claude provide two things. The first is the comparable company analysis itself as an Excel (.xlsx) file. The second is a summary that highlights three items: the rationale for selecting the peer group, key insights about which companies trade at a premium or a discount, and median multiples for reference. The repository treats output of this kind as draft analyst work product for review by a qualified professional.